**Q: Claude API user profiles: how do I describe what kind of customer a profile stands for? Person, company, charity, agency?**

The type for this is `UserProfileExternalUserEntityType`, which says what kind of entity the user profile represents. It has four values:

```
UserProfileExternalUserEntityType = "individual" or "business" or "non_profit" or "government"
```

Your four examples line up with `individual`, `business`, `non_profit` and `government`, in that order. Note the underscore in `non_profit`. The value is the entity's kind as the platform states it, which means that your platform, the one registering the end customer as a user profile, is the party making the statement.